A market-research agent on the Claude API calls search tools for many turns and then has to write its final report with no more lookups. The developer's shortcut is to delete the tool list from that last request.

That shortcut conflicts with preserved thinking. The API checks each replayed `thinking` block to confirm that what came before it is unchanged, and the tool set takes part in that comparison. `tool_choice` does not, so it can change freely between requests.

To switch tool use off, keep `tools` in the request as it was and add:

```json
"tool_choice": {"type": "none"}
```

Never remove `tools` for this purpose. The rule also binds any library, proxy or gateway offering a "no tools" option: it should set `tool_choice` and forward the tool definitions.